On Google Cloud, the models a company can use when offering its customers Enterprise Frontier Safeguards (EFS) depend on who manages the platform. Opus, Sonnet and Haiku models, along with Fable models, are supported on Claude Models on Google Cloud (Anthropic managed). The shorter Messages API list in this beta of EFS for customer traffic contains Claude Fable 5, Claude Fable 5.1 and Claude Fable 5.2 alone, and it belongs to Claude Models on Google Cloud (Google managed).